On the Claude API, interleaved thinking (Claude's reasoning between tool calls) is available on one set of models for both the Messages API and Managed Agents:

- Opus: 4.6, 4.7, 4.8, 5, 5.5 and 5.6
- Sonnet: 4.6, 5, 5.5 and 5.6
- Haiku: 5.5
- Fable: 5, 5.1 and 5.2
- Mythos: 5, 5.1, 5.2 and Mythos Preview

Claude Opus 4.5 and Claude Haiku 4.5 sit outside this set. They have only a Messages API beta that depends on the deprecated extended thinking.